`DROP DATABASE` and `CREATE DATABASE`, with no error after them, are what a successful test load of a self-hosted Claude Managed Agents backup prints on Docker Compose. If an error appears, fix its cause and run the same load command again. When you're done, delete the second database that held the test load:

```bash
docker compose exec -T postgres sh -c 'psql -U "$POSTGRES_USER" -d postgres -c "DROP DATABASE ${POSTGRES_DB}_restored"'
```